**The dashboard machine collects nothing**

A solar installer runs a quote-drafting agent on self-hosted Claude Managed Agents, where the company operates the server. The developer enabled metrics with one environment variable, yet the Prometheus scraper on another machine gets no data.

```
OTEL_METRICS_EXPORTER=prometheus
```

The server's Prometheus metrics endpoint is off by default. Turned on this way with no address set, it listens on `localhost:9464`, which only the same machine can reach. A scraper on the server's own machine can collect from it.

Before exposing it more widely, he should know that the endpoint asks for no credential, so where it listens decides who can read it. On Kubernetes the behavior differs: enabled through the server Helm chart, it listens on port 9464 of every server pod, and anything with a route to a pod's address can reach it unless a NetworkPolicy blocks that traffic.